**I started a Code session in Claude Desktop and got "Couldn't verify your sign-in," while my teammate doing the same thing got "Organization not allowed on this computer." Is my login broken?**

You're probably hitting the same restriction on different app versions. In standard Claude Desktop, when other accounts are blocked, "Organization not allowed on this computer" appears when a Code session or a task tries to start in an organization that isn't allowed. Versions from 4.23118.0 up to, but not including, 6.6395.0 show "Couldn't verify your sign-in" for that same situation. If your version falls in that range, look at which organization the session is starting in, since it may not be an allowed one.